**Any danger in setting a low context editing trigger, say 20,000 tokens, on a quick agent job just to be safe?**

It can make the job noticeably more expensive. Context editing clears tokens from the prompt once it passes a threshold. Anthropic tried it on a short job, triaging 20 issues with Claude Sonnet 5 on August 19, 2026, with prompt caching and input trimming already on. The setting cleared at least 2,000 tokens once the prompt passed 20,000 and kept the three most recent tool uses. The job cost $0.42 USD a run with no context lever, and context editing raised that by 73%, as the mean of three runs. For a short agent run, measure cost with and without it before enabling it.